**Q: When a project stalls, the bio-research plugin's Decision Tree Navigation skill says to abandon the approach and pivot, doesn't it?**

Not automatically. More troubleshooting remains one of the two possible outcomes. The skill, part of Anthropic's bio-research plugin, offers a five-step framework for each major branch point:

1. Acknowledge the stuck point.
2. Step to Level 2, the strategic view, and evaluate with fresh eyes.
3. Consider what is newly possible, in technology or knowledge.
4. Generate 3 alternatives.
5. Decide: troubleshoot more or pursue an alternative.

What the skill warns against is endless troubleshooting without reassessing the plan. The choice to continue or switch comes last, after the three alternatives are on the table.